**Q: I fire lots of concurrent Claude requests from async Python. Can I swap the HTTP layer for something with better concurrency?**

Yes. The Anthropic Python SDK uses `httpx2` as its default HTTP backend, and `aiohttp` is the alternative for improved async performance. Install the extra first:

```bash
pip install "anthropic[aiohttp]"
```

Then pass `DefaultAioHttpClient()` as the `http_client` of the asynchronous client, `AsyncAnthropic`, opened with `async with`:

```python
import asyncio
from anthropic import AsyncAnthropic, DefaultAioHttpClient


async def main() -> None:
    async with AsyncAnthropic(http_client=DefaultAioHttpClient()) as client:
        message = await client.messages.create(
            max_tokens=1024,
            messages=[{"role": "user", "content": "Hello, Claude"}],
            model="claude-opus-5-6",
        )
        print(message.content)


asyncio.run(main())
```

Both classes are imported from `anthropic`.